To enter a meeting on behalf of a particular Zoom user, a Linux Meeting SDK bot first needs a token for that user. The partner-built Zoom plugin's bot guide gets one by sending `POST https://api.zoom.us/v2/users/{userId}/token?type=obf&ttl=7200` with an `Authorization: Bearer` access token. The result is the user's OBF ("on behalf of") token, returned in the `token` field next to `expire_in`, as in the guide's sample response:

```json
{
  "token": "eyJhbGc...",
  "expire_in": 7200
}
```